Enterprise Frontier Safeguards (EFS) on Claude Platform isn't given to an organization that processes protected health information (PHI). The PHI confirmation in the Verification Portal has a cost too: stating that an organization doesn't process PHI rules out HIPAA readiness for that organization. If a company's customer traffic includes PHI, it should first plan how to split that traffic out, and accept the EFS terms afterward.